**From `earth.pdf` to `"earth"`: labeling a PDF for Claude on Amazon Bedrock**

When a PDF such as `earth.pdf` is sent to Claude on Amazon Bedrock, it is labeled with its filename minus the `.pdf` ending, which gives `"earth"`. That shortened filename belongs in the `"name"` field, a required part of the `"document"` object in the message content. In Python, the path used to open the file keeps its extension while the field drops it:

```python
with open("./earth.pdf", "rb") as f:
    file_bytes = f.read()

block = {"document": {"format": "pdf", "name": "earth", "source": {"bytes": file_bytes}}}
```